On Tuesday morning a moderator calls in sick, a product manager asks to sit in on the afternoon session, and one interview has to be dropped entirely. Tom coordinates the schedule in Rally and wants to know what his AI assistant could reach for.

Managing interview sessions is one of the stated capabilities of Rally's MCP server, and the Rally MCP plugin in the Claude marketplace lists these interview tools:

```
get_interview
get_interview_brief
add_interview_guest
change_interview_host
cancel_interview
```

By name, `change_interview_host` fits the absent moderator, `add_interview_guest` fits the product manager and `cancel_interview` fits the dropped session. The plugin also lists `get_my_availability` and `get_current_user`. According to the listing, access follows Tom's existing Rally permissions.